**Validating a model dropdown in an admin panel**

A fitness-studio software company lets staff choose which model powers its class-scheduling agent, whose jobs run on company servers. The dropdown is currently a free-text box, and the developer wants to replace it with a fixed list.

Self-hosted workers for Claude Managed Agents (beta on the Claude API and Claude Platform on AWS) support these models:

- Fable: `claude-fable-5-2`, `claude-fable-5-1`, `claude-fable-5`
- Mythos: `claude-mythos-5-2`, `claude-mythos-5-1`, `claude-mythos-5`, `claude-mythos-preview`
- Opus: `claude-opus-5-6`, `claude-opus-5-5`, `claude-opus-5`, `claude-opus-4-8`, `claude-opus-4-7`, `claude-opus-4-6`, `claude-opus-4-5-20251101`
- Sonnet: `claude-sonnet-5-6`, `claude-sonnet-5-5`, `claude-sonnet-5`, `claude-sonnet-4-6`
- Haiku: `claude-haiku-5-5`, `claude-haiku-4-5-20251001`

That makes 20 entries. Two of the IDs end in a date, `claude-opus-4-5-20251101` and `claude-haiku-4-5-20251001`, so the developer copies those exactly as written instead of trimming them to match the others.